Collecting a streamed answer and its thinking into separate strings means checking what each increment holds before reading it. With the Anthropic Python SDK and the Claude API, increments arrive as `content_block_delta` events. The delta's `type` selects the field to read: `event.delta.text` when it is `"text_delta"`, and `event.delta.thinking` when it is `"thinking_delta"`.

```python
answer, thinking = "", ""
with client.messages.stream(
    model="claude-opus-5-6",
    max_tokens=64000,
    thinking={"type": "adaptive", "display": "summarized"},
    messages=[{"role": "user", "content": "Check this proof"}]
) as stream:
    for event in stream:
        if event.type == "content_block_delta":
            if event.delta.type == "text_delta":
                answer += event.delta.text
            elif event.delta.type == "thinking_delta":
                thinking += event.delta.thinking
```